**Quick check: in `/analyze-fx-carry`, the annualized carry number is just read off the spot quote, isn't it?**

No. In the LSEG Financial Analytics Plugin's `/analyze-fx-carry` command (anthropics/financial-services), annualized carry is computed in the forward step, after spot. Claude is first told to call `fx_spot_price` with the currency pair and pull out the mid, bid and ask rates along with the bid-ask spread. Next it is told to call `fx_forward_price`, passing both the pair and the target tenor, and to extract the forward rate and the forward points. At that step Claude is instructed to compute the annualized carry. The spot call needs only the pair, while the forward call also needs the tenor.